A platform lead at a logistics company wants to know which parts of her team's pager duty @Claude in Slack could help with, from the first alert to the end of a shift. The claude-tag-oncall plugin, in Anthropic's claude-tag-plugins GitHub repository, provides six skills that cover this span. `oncall-init` is the one-time setup in a team's monitoring channel. `incident-init` runs on Claude's first turn in a new incident or alerts channel. `incident-investigate` looks into alerts, incidents and customer-reported problems. `incident-sitrep` posts numbered status reports while an incident is live. `incident-postmortem` writes the review after mitigation. `oncall-handoff` produces the summary at rotation change. She would begin with `oncall-init`, because it saves her team's section of the oncall memory, the shared workspace notes that every channel, including each new incident channel, starts from.